**Claude Tag: "Claude can't work with you in this conversation: it couldn't confirm"**

A notice from Claude Tag, the Claude app in Slack, may be visible only to you and start with "Claude can't work with you in this conversation: it couldn't confirm". This one needs different handling from other shared-channel problems. Instead of moving to a single-workspace internal channel or a DM, ask your Claude admin to check the causes of the notice. The Claude admin is whoever manages your organization's Claude account at claude.ai.